`CLAUDE.md` and `AGENTS.md` files are where a repository's project-wide rules belong for Claude Code. Code Review, the Claude Code feature that reviews pull requests, reads these files. If a change clearly breaks one of the rules written in them, Code Review can flag the violation, and it does so at whichever severity level fits the issue.